A bootcamp instructor runs the setup script for an error-fixing demo, and it appears to hang. He wants to know what it is doing and where the app gets its resource IDs.

In the Sentry autofix quickstart (anthropics/claude-quickstarts), the Managed Agents resources are created with:

```bash
ant auth login
npm install
./agents/setup.sh
```

The script runs `ant apply --yes agents/issue-fixer`, which creates or updates the agent, the environment and the vault, and writes their IDs to `claude-lock.json`. The app reads the IDs from that file. When the vault has no credential for `https://mcp.sentry.dev/mcp`, the script then runs the Sentry login, and that first run waits on the user's browser consent. The apparent hang is that wait. When Claude Code drives the setup, the project's CLAUDE.md says to give the command a long timeout or have the user run it in their own terminal.